Grouping Claude Platform spend by workspace raises the question of where the default workspace's share appears. Code written for the legacy Usage and Cost API finds it where `workspace_id` is `null`. To get the default workspace's usage and cost listed under its real `wrkspc_` ID, the same kind of identifier other workspaces have, use the Usage and Cost Analytics API.